**Q: To cut spend, I'm about to build a setup with two Claude models sharing the work. Anything I should try first?**

Sweep effort on the model you already use. The `effort` parameter sets how much thinking, tool calling, and self-verification Claude does, and lower levels usually cost less per task. Take a sample of your own traffic, run it at two or three effort levels with each level in its own session, and record accuracy and cost per task for each.

Those points form an accuracy-versus-cost curve for a single model. That curve is the baseline your multimodel design has to beat, so you need it in hand before you can tell whether the second Claude model pays for itself.